A Claude Code cloud session handles environment setup for you, which makes it the right tool for repositories you don't have locally. The session runs on cloud infrastructure and works with a GitHub repository you have access to. If you need to change a repository that you haven't cloned, or one that you would rather not set up on your machine, start the task as a cloud session instead of a local one.